Pointing a Claude workspace rate limit update at a group that the workspace has no use of fails as "not found": the Rate Limits API answers 404 when `rate_limit_id` refers to a group the workspace can't use. The same 404 status covers a workspace that isn't found. An invalid request draws a 400 instead, and so does any update aimed at an archived workspace. These statuses apply to `POST /v1/organizations/workspaces/{workspace_id}/rate_limits/{rate_limit_id}`, the endpoint called Set Workspace Rate Limits, which Claude Platform on AWS doesn't provide.